**Authenticating to a plugin marketplace with a helper**

An organization that wants Claude Desktop on 3P to authenticate to its plugin marketplace through a helper has to fill in two fields of the entry. The helper's path goes in `credentialHelper`, and the authentication method must be set to match:

```json
"credentialKind": "credentialHelper"
```

The path is mandatory with that method and invalid with others, such as `"userGit"` or `"inferenceCredential"`. The field that chooses among these methods is `credentialKind`.